# EFS and ZDR compared: what a platform's two offerings share

Enterprise Frontier Safeguards (EFS) and zero data retention (ZDR) are separate things that a platform can give its end customers on Claude Platform, yet they rest on a single mark. The mark is the platform's statement, set on a customer's user profile, that the customer is eligible.

| Aspect | Shared or separate |
| --- | --- |
| Mark on the user profile | Shared |
| Beta for creating and marking in one request | Shared: `platform-efs-attestation-2026-11-05` |
| Request field for the mark | Shared: `policy_attestations` |
| Status field | Shared: `programs.efs.status` |
| Terms | ZDR has its own |
| Workspace | ZDR has its own |

**Creating profiles.** A create request that carries the beta and `policy_attestations` produces a marked profile, whichever offering the customer gets. Java and PHP spell the field `policyAttestations`; C# and Go spell it `PolicyAttestations`. SDK and CLI users call the beta create method and pass the beta to it.

**Reading status.** A ZDR customer's standing appears under the `efs` name because of the shared mark. In C# and Go the path is `Programs.Efs.Status`.

**Losing ZDR.** A mark doesn't guarantee ZDR. Anthropic can decline it for a marked customer or withdraw it later, and the ZDR workspace might keep answering that customer's requests without an error. For that reason the platform checks the status on a schedule.

**Stopping ZDR.** Stopping means moving the customer's requests for models under the platform's ZDR terms to 30-day retention. Some refusals never show up in the status, so an instruction from Anthropic to stop calls for the same move.